Rounds tuned against a faulty grader may have chased what the grader rewarded by mistake. A developer hill-climbing a Claude-powered app finds out after fixing the grader and re-grading all variants: either the old winner still tops the ranking with its margin over the baseline intact, or a different variant leads, or the margin has shrunk to noise. Only the first outcome lets the loop proceed. For the other two, `/claude-api hillclimb` presents a before/after grade table and proposes a restart from baseline.